The provisioning script for a chess-coaching platform needs a few more lines: the team wants a recurring job confirming that no Access Transparency event was removed or altered after Anthropic committed it to their log. Claude Platform's transparency log (beta, read through the Compliance API) has an open-source verifier for this, `axt-verify`. Installing it takes Go 1.27 or newer, and `run` is the command to schedule.

```bash
go install github.com/anthropics/axt-verify/cmd/axt-verify@latest

export ANTHROPIC_COMPLIANCE_ACCESS_KEY="<your Compliance Access Key>"
axt-verify --org <org UUID> \
  --state /var/lib/axt-verify/<org UUID>.state \
  run
```

Take the organization UUID from the Claude Console. The `--state` file is where each run saves its verified checkpoint and progress for the next run. The scheduler has to set `ANTHROPIC_COMPLIANCE_ACCESS_KEY` in the job's environment, because `axt-verify` reads the Compliance Access Key only from that variable and never from a flag or a file.